Anthropic says it was one of the first AI companies to earn ISO 42001 certification for responsible AI. The company also says it publishes the policies, evaluations and risk reports behind its models so that customers can hold it to them. It makes both statements in its Enterprise AI Transformation Guide for Life Sciences, where it calls governance core to how it builds.